**Expressing a Claude Code completion check as written instructions**

A review of whether a task is finished does not have to be a shell script. In an example from claude.com's December 11, 2025 article "Claude Code power user customization: How to configure hooks", the check is a block of text attached to the Stop event. It asks for the answer 'complete' when all requirements are met, or 'continue' together with what still needs doing. Where a shell-based hook declares `"type": "command"`, this one puts its text in a `"prompt"` field and declares a different type:

```json
"type": "prompt"
```